**My first MCP call just sits there**

*I hooked an MCP server up to my agent through the Claude API, set no permissions at all, and the first call never ran. Broken?*

Most likely it is waiting for you. In Claude Managed Agents (beta), a permission policy controls when an enabled tool runs, and in the API an MCP toolset defaults to `always_ask`. Under that policy every MCP tool call waits for your approval, and it stays that way unless you set `auto` or `always_allow` on the `mcp_toolset` entry. Reserve `always_allow` for servers you trust. Amazon Bedrock uses a different default: an MCP toolset sent with no policy gets `auto`, where the server decides to allow, deny or ask, or `always_ask` where `auto` isn't available.